A solo developer building a recipe-suggestion app has been rewriting the instructions she sends to Claude and pasting sample inputs one at a time to see what changes. She wants one place to draft the instructions, try them on several inputs and look at the results together. On July 9, 2024, Anthropic announced that the Anthropic Console could handle all three steps: users could generate, test and evaluate prompts directly there. The new features named in that announcement included automatic test case generation, where Claude produces sample inputs for a prompt, and side-by-side output comparison, where the results of different prompts appear next to each other. For the recipe app, that means drafting, testing and judging a prompt without leaving the Console.